The beta header `managed-agents-2026-04-01` unlocks async tools in Claude Managed Agents, and the feature lists no second beta header. A beta header gives access to experimental features and new model capabilities ahead of their arrival in the standard API. Sending the header doesn't turn async tools on by itself. To let the agent keep working during tool calls, also set `async_tools` to this value when you create the session:

```json
{"type": "enabled"}
```